**How zero data retention appears in the Workspace data source**

An organization's zero data retention can apply to a Workspace that continues to have External Storage attached; the attachment does not rule it out. The Anthropic Terraform provider signals this state, as distinct from `external` and `internal`, in the safeguards storage setting of `anthropic_beta_workspace`. Read with the `efs-2026-10-01` beta value, the option that marks it is `none`, found at `inference_data_privacy.safeguards_storage.none`.

```hcl
data "anthropic_beta_workspace" "ws" {
  workspace_id = var.workspace_id
  betas        = ["efs-2026-10-01"]
}

locals {
  zero_retention = data.anthropic_beta_workspace.ws.inference_data_privacy.safeguards_storage.none
}
```